**Decision guide: what belongs on a civil element chart**

A civil element chart breaks a cause of action or defense into its elements and sets evidence against each. The `/claim-chart` skill in the Litigation Counsel plugin of Anthropic's claude-for-legal repository gives Claude guardrails for the choices that arise while building one.

**Is the element list ready to use as loaded?** No. It is only a baseline. The controlling pattern instruction, such as CACI, NYPJI or a federal circuit pattern charge, or the controlling statute, must always be confirmed. The authority used is then stated on the chart's `_elements` sheet.

**The facts might support a count that the complaint does not allege. Should it be charted?** No. Only what is actually pleaded goes on the chart, and exploring an unpleaded count is a different analysis.

**The chart maps an affirmative defense. What else must be recorded?** The burden. The chart notes whether it rests on the defendant, as it does for most such defenses, or whether raising the defense shifts a burden to the plaintiff.

**The case is at the pre-filing or pleadings phase. What is the test?** The output asks whether the complaint alleges each element with plausibility, citing *Ashcroft v. Iqbal*, 556 U.S. 662 (2009) and *Bell Atl. Corp. v. Twombly*, 550 U.S. 544 (2007). Where an element rests on information and belief and lacks factual support, the skill regards it as a 12(b)(6) target.

**An element shows as a gap. Is the claim finished?** The skill says it is not: a gap is a lead that tells counsel where to dig. An expert report, a declaration or discovery can close it.